Claude Opus 5.6 and Claude Sonnet 5.6 are models in the current Claude lineup. Opus 5.6 costs $4 per million input tokens and $20 per million output tokens, while Sonnet 5.6 costs $2 and $10. Each has a 1M-token context window and 128K max output on the synchronous Messages API. Both use always-on adaptive thinking, in which the model decides how much to think, with `effort` defaulting to `medium` on the Claude API. Their reliable knowledge cutoff is October 2026.